Five agents writing to a single tab-separated file caused a stall that only a human caught. The agents were inventory classifiers working in parallel during Run 2, the 2026-06-11 port of tinyexpr from C to Rust, and one stopped partway through an append while they competed for the shared TSV. The run notes of the Claude Code Migration Kit, Anthropic's reference repository for migrations, record three elements in the remedy: mechanical `wc -l` receipts, a self-healing progress invariant, and the pattern they call shard-then-merge.